The role offered in an invite to a Claude Enterprise organization shows up in audit logs as `invited_role` on four events: `org_user_invite_accepted`, `org_user_invite_rejected`, `org_user_invite_re_sent` and `org_user_invite_deleted`. The recipient's address, `invited_email_address`, appears in the event info of the re-sent and deleted events, and the re-sent event adds `invite_uuid`. Sending an invite in the first place is logged as `org_user_invite_sent`, and removing a user from the organization is logged as `org_user_deleted`.